A message from Anthropic arrives at a bike-share operator's support assistant team, and it asks something. The engineer who built the tooling wonders whether to send the answer as a response to a case.

The message is a Safety Notice, available through the Safety Cases API (beta, part of the Compliance API). A Safety Notice concerns one or more of your Safety Cases, or your organization as a whole, and it can ask for an answer by a set time. Its `kind.type` determines the route. For `question`, the answer goes through your Anthropic account team, which is the case here. For `response_requested`, the answer is a response to the Safety Case itself. A `warning` is a warning. Since Anthropic can add other kinds, the tooling should accept a `kind.type` that it hasn't seen.